The developability reference panel in Binder Gauntlet's back-tests page (`binder-gauntlet/backtests.md` in the anthropics/life-sciences repository) is a set of 24 proteins whose sequences are public. Sixteen are marketed or clinical-stage, and eight are research proteins. The research group is made up of published de novo binders and folds, together with engineered scaffolds that stand in for clinical scaffold drugs of the same classes whose sequences are not public. Binder Gauntlet is a skill for designing and checking de novo miniprotein binders, and its designs are read against the descriptor ranges computed for this panel.